**Who tells the model that a call is still running?**

*Porting code to Claude Managed Agents. In my Messages API app, I notify the model that a tool call is in progress and deliver the result afterward. What's the equivalent "still running" message for a Managed Agents session with async tools?*

You don't send one. Both products use the name "async tools," but they are different features. With the Messages API's async tools, your code is responsible for telling the model that a call is still running and for sending its result later. With Managed Agents async tools, the server does that. Each call in a Managed Agents session gets at most one result, so don't carry over a pattern that sends a placeholder first and the real output second.